**Save changes** acts without a confirmation dialog box when a Linked billing app (Claude Platform OAuth, beta) has the status **Testing**, **In review**, or **Not approved**, which includes a live app whose change is in review. It stores edits to the name, homepage, or redirect URIs and leaves the status as it was. The logo needs no button in these states, since it saves on upload or removal. If a review is under way, Anthropic reviews the app as you edited it, in place of the earlier version.